Aisha is mocking up a status card for an internal portal and needs sample data shaped like a real lookup of staff requests for one integration. She would rather not guess the field names.

Her card will read from the Get Connector Request endpoint, `GET /v1/organizations/connector_requests/{directory_connector_id}`, in the beta Connectors API for Claude Enterprise organizations. Its example 200 response has these top-level fields, shown with placeholder values and the two nested objects left empty:

```json
{
  "blocked": true,
  "connector_id": "connector_id",
  "created_at": "2019-12-27T18:11:19.117Z",
  "directory_connector": {},
  "latest_requested_at": "2019-12-27T18:11:19.117Z",
  "resolution_id": "resolution_id",
  "resolved_at": "2019-12-27T18:11:19.117Z",
  "resolved_by": {},
  "status": "approved",
  "type": "connector_request"
}
```

In this example `blocked` is a boolean, `status` is `"approved"`, and `type` is `"connector_request"`. The object has no top-level ID of its own and is addressed by `directory_connector.id`. Live calls need the header `anthropic-beta: ce-connectors-2026-09-16`.